**Extra objects created by a `spawn-runner` hook**

A `spawn-runner` hook submits the workload for an on-demand runner in a Claude Code self-hosted environment (public beta on Team and Enterprise plans), and it may create other objects too. Name each of them after the order ID in `CLAUDE_RUNNER_ORDER_ID`, create each with its own command, and accept an already-exists answer as success. When an object holds a secret, print a fixed message in place of the command's output, because what the hook prints appears in the orchestrator's log.